**One of my sessions just stopped making progress and I got `session.budget_reached`. Is it dead?**

It's paused, which is different from terminated. When a Claude Managed Agents session reaches the budget you set, it pauses and the `session.budget_reached` webhook (beta) fires.

The event is tied to the budget value. Any one value triggers it at most once, so don't expect reminders while the session sits paused. Changing the budget arms the event again, and it can then fire when the session reaches the new value. When you pick that value, remember the amount is in cents: `"500"` is $5. A session that has actually ended, through an unrecoverable error or archival, reports `session.status_terminated` instead.